**Q: Our Claude Enterprise MCP tunnel runs on one Kubernetes cluster. If that cluster goes down, we lose it. Do we need a second tunnel as a backup?**

You can keep the tunnel you have. In Claude Enterprise, a single MCP tunnel can run on several clusters or hosts, and each of them gets its own install of the tunnel stack. With a second install elsewhere, the tunnel keeps serving when one cluster or host stops.

The same capability covers migrations. When the tunnel has to move to new infrastructure, add an install at the new location first, and then remove the old install. Staying available through an outage and moving the tunnel are the two situations in which running several installs is the right choice.